**Where a platform's own Claude usage goes when it offers EFS**

*I'm new on the team. We offer Enterprise Frontier Safeguards to customers, but our engineers also call Claude for our own tools. Should I pick a user profile for those calls and use the EFS workspace?*

No on both counts. A platform that offers Enterprise Frontier Safeguards (EFS) sends requests for its own use through its internal organization, and those requests carry no user profile ID. The `anthropic-user-profile-id` header is how you attach a customer's user profile to a request made for that customer, so leave it off your team's internal calls. The workspace with EFS on is the route for customers whose bucket you hold.